**Organization webhooks in the Anthropic Terraform provider**

The Anthropic Terraform provider, installed from the address `anthropics/anthropic`, manages an Anthropic organization and Claude Managed Agents resources as code. It is beta pre-release software. One of its resources, `anthropic_beta_organization_webhook`, describes a webhook endpoint: an HTTPS URL that receives a signed request for every event it has subscribed to. The endpoint is owned by the organization itself and not by any one of the organization's workspaces.

The resource needs an organization-level credential. A 404 comes back from the API in two situations. In the first, Anthropic has not enabled the feature for the organization. In the second, the `org:admin` token is tied to a workspace other than the default one.

Two arguments are required in every configuration:

| Argument | Type | Meaning |
|---|---|---|
| `enabled_events` | Set of String | The event types to deliver to the endpoint, with at least one listed |
| `url` | String, Sensitive | The HTTPS URL that deliveries are sent to |

An empty `enabled_events` set therefore does not meet the requirement.

A further argument, `betas`, is optional and takes a List of String. Its entries are values for the `anthropic-beta` header. That header draws on three places: the value `webhooks-2026-10-07`, which is always sent, the `betas` set on the provider, and the `betas` set on the resource. The resource's list adds to the other two, so a configuration does not need to name `webhooks-2026-10-07` for that value to be sent.